When someone asks to set up, configure or tailor a plugin, or to adjust its settings, the job is to fit a Claude Code plugin to one organization's tools and workflows. The Plugin Management plugin in the Claude marketplace includes a skill meant for these requests, called `cowork-plugin-customizer`.